**Q: We're set up with "Your own server certificate" on a Claude Enterprise MCP tunnel, and the root behind it has a 2,048-bit RSA key. Big enough, or does it need replacing with an elliptic-curve one?**

The key is fine as it is. With the **Your own server certificate** option, the key of your certificate authority (CA) may be RSA or ECDSA, and 2,048 bits is exactly the minimum size for RSA. Anything smaller doesn't qualify.

Two cautions apply. The **Your own CA** option accepts only an ECDSA key with no passphrase, so this RSA root wouldn't meet that option's rule. And if you ever create a new CA for the tunnel, use ECDSA P-384. The root still has to satisfy the remaining CA requirements.